**Is there a way to inspect a mod someone installed before Claude Code loads it, and say no?**

There is, using a mod of your own. Whenever another mod (a plugin that runs code inside Claude Code) is about to load, your mod receives an event named `plugin.register`. It carries the same list that the `claude plugin validate` command prints, including the mods API methods that the loading mod calls. A mod listed in the `prependPlugins` setting can read that list and refuse the loading mod.

By default this check fails open: if your `plugin.register` hook throws or exceeds its time limit, Claude Code skips the hook and the mod being checked loads. To fail closed when the check throws, add a `.catch` handler to the hook.